**A teammate says our Claude API eval, 100 pass/fail cases with two runs each, is accurate to a point or two. Is there a quick way to check that?**

There is, and the claim is too optimistic. For a pass-rate metric, the noise floor (half-width of the paired-difference 95% confidence interval) is roughly `1/sqrt(n·R)`, with n cases and R reps, meaning repeat runs per case. In plain Python:

```python
from math import sqrt

def noise_floor_points(n, R):
    return 100 / sqrt(n * R)

noise_floor_points(100, 2)  # about 7
noise_floor_points(25, 2)   # about 14
```

So 100 cases × 2 reps gives about ±7 points, and 25 cases × 2 reps gives about ±14. The formula is an approximation, and it applies to pass rates.